Subtext, a session replay product for AI agents, is put to work through a link. Its Claude marketplace listing says to hand the agent a Subtext session link from wherever that agent already looks. The listing names four such places: a Sentry issue, a Linear ticket, a support thread and a PR (pull request).